# Acceptance criteria: QA sign-off for an agent on Claude Sonnet 5.6

**Story.** As a user of a research agent built on the Messages API, I get comparable answers and can still follow the agent's work after it moves from Claude Sonnet 4.6 to Claude Sonnet 5.6.

**Criterion 1: the effort level was chosen by experiment.** The old integration set a thinking budget through `budget_tokens`. No fixed mapping converts that number into a value for `output_config.effort`. QA expects results for two or three levels on Claude Sonnet 5.6, with `medium` tested first.

**Criterion 2: long progress updates are visible.** Progress updates are the notes that the model writes between tool calls. Claude Sonnet 4.6 delivers them in `text` blocks, as do Sonnet 5, Sonnet 4.5, Sonnet 4, Haiku 5.5 and Haiku 4.5. Claude Sonnet 5.6 moves an update longer than a sentence or two into a `thinking` block, which has no text by default. QA runs a task with several tool calls and confirms that longer updates appear. An interface that showed updates through `between_tools` on Claude Sonnet 5.5 loses them too and needs the same test.

**Criterion 3: the panel shows activity without reasoning summaries.** The design calls for status notes only, so requests set thinking `display` to `"updates"`, which returns just a summary of each progress update. QA verifies that the `thinking-display-updates-2026-08-18` beta header is sent, because that value requires it.

**Criterion 4: history tests ran outside a batch.** Claude Sonnet 5.6 applies a prefix check, confirming that nothing before a returned thinking block has changed. Batch results are not accepted as evidence, because a failing batch item returns no error by default and the API can drop its failing blocks.